**My code that embeds srt stopped compiling where it reads filesystem entries as strings. What's the type now?**

In Anthropic Sandbox Runtime (srt), the four lists of `SandboxRuntimeConfig` (`denyRead`, `allowRead`, `allowWrite` and `denyWrite`) have type `FilesystemPathEntry[]`, which is `(string | { path: string; literal: true })[]`. The object form marks a path that is never read as a pattern. `getConfig()` gives entries back in the form they were given, so code that reads an entry as a string stops compiling. This expression yields the path either way:

```ts
typeof entry === 'string' ? entry : entry.path
```

One related problem raises no compile error: a list joined into text prints `[object Object]` for a marked entry.